**Guide: Matching the Work to the Claude Tool at Salesforce**

According to Anthropic's case study, Salesforce embraced AI early in three ways: it rebuilt its software development around Claude Code, it extended Claude to teams beyond engineering, and it launched Agentforce so that organizations could build, deploy, and govern trusted AI agents. As a result Claude appears in several places, and each is tied to a different kind of work.

**If the work is engineering on Salesforce's codebase,** the tool is Claude Code. Salesforce made it the primary AI agent across engineering because, in the case study's account, it reasons reliably over the company's enormous codebase.

**If the coding happens in Salesforce's own development environment,** that environment is Agentforce Vibes, and its default coding model is Claude.

**If a team is in a channel and wants to delegate a task,** Claude Tag fits. It lets teams hand work to @Claude in any channel, and Slack served as its launch partner.

**If an employee is working in Claude and needs what is in Slack,** the Slack MCP in Claude Enterprise is the route. It lets the employee pull Slack context into Claude and act on that context directly.

The last two options differ in their starting point. Claude Tag begins in a channel and passes work to @Claude, whereas the Slack MCP begins in Claude and draws Slack context in.